Beta headers on Claude Platform give access to experimental features and new model capabilities before those become part of the standard API. Self-hosted sandboxes in Claude Managed Agents need one. This feature moves an agent's tool execution into infrastructure you control while Anthropic keeps running the agent, and the header it requires is `managed-agents-2026-04-01`. The beta status holds for every Claude model, so the requirement stays the same whichever model is configured on the agent.